Comparing every adapted handout or slide against the original page means checking each output yourself. The alternative is to check the decisions behind the outputs: which parts were altered and which were omitted. To get those decisions in writing, add a line to the prompt asking Claude to list its changes and omissions alongside the result. The technique applies any time Claude rewrites, simplifies or adapts something a user gave it, including leveled materials built in Claude Cowork with Claude Opus 5.5.